Admin API keys on Claude Platform start with `sk-ant-admin` and are created in the Claude Console by organization admins. One such key works on most endpoints of the Admin API, the organization management API under `/v1/organizations/*`, but not on the OAuth-only ones such as service accounts, federation issuers and federation rules. It also can't call the Messages API, so it has no use for sending prompts to Claude.